"Run Cowork in the cloud" is an organization-wide toggle on Team and Enterprise plans, located in Organization settings > Cowork. It controls cloud sessions of Claude Cowork, which run tasks on Anthropic's infrastructure, and it is separate from the toggle that enables Cowork itself. On Team plans it is on by default, and an owner can turn it off at any time.